A catering company's agent on the Claude API can pay only invoices that are approved, and only to suppliers on a list that the company keeps. Both rules are enforced in code. Does it still matter what a supplier writes in an email that a tool passes to Claude?

It does. Tool output can't get past checks in the application's own code, but it can change which approved step or listed value Claude uses, and when. A crafted email might lead Claude to pay one approved invoice ahead of another, or to pick a different listed supplier.

Three practices lower this risk without removing it. Treat all tool output as untrusted and keep it in `tool_result` blocks. Have code say where third-party text came from. Replace `<` with `&lt;` and `>` with `&gt;` in that text, unless Claude must see it exactly, as with source code that it edits.